Exact match works well on a Claude app that returns a single number and poorly on one that drafts a summary, where many phrasings are valid. Both apps still need each eval output converted into a score or a pass/fail, but by different methods. What separates them is whether the set of possible outputs is constrained or open-ended, and so the grading method should be matched to the output's shape.